**What Claude Cowork does after the first audit-prep prompt**

Claude Cowork, in the Claude desktop app, may respond to the initial prompt of an audit-prep task with questions about the audit scope and requirements. It may then list its steps and mark each one done as it works. Answering the questions is useful for two reasons: Claude can work more independently, and the results it produces come closer to finished.